# Runbook: a backup job hangs and Claude keeps calling `wait`

**Applies to:** an operations agent on the Claude Messages API that answers `start_backup` with a running result (`status: "running"`), offers a `cancel_backup` tool that takes a job ID, and declares the wait tool:

```json
{ "type": "wait_20261101", "name": "wait", "max_wait_seconds": 600 }
```

**What you see.** The conversation log repeats the same pair: a `wait` call from Claude, then the application's answer `No news. The wait ended after 600 seconds.` That is the wording Anthropic recommends when no late result accompanies the answer and a call is still running, with the whole seconds held filled in.

**Why it repeats.** The application holds a `wait` call, leaving it unanswered, until a result is ready, the user writes, or the time limit passes. The limit is whichever is smaller of `max_wait_seconds` and the call's `timeout_seconds`. It bounds one wait only. Claude can call `wait` again, so the limit never stops the backup call itself.

**Steps**

1. Check whether the job is really stuck on the backup system. The API doesn't report which calls are running; your application tracks that.
2. Confirm that the running result's `content` named the job ID. Claude needs the ID to use `cancel_backup`.
3. To give up on the job, have the application end the call early. Lowering the limit won't do it.
4. If Claude calls `wait` once nothing is running, answer without holding: `No call is running.`

**Related risks.** A wait that lasts longer than the prompt cache's lifetime loses the cache. If `max_wait_seconds` is removed and Claude omits `timeout_seconds`, a hold has no limit, so consider enforcing one in your code.